# Worked example: resuming a proxied Claude Code session without the proxy

Priya spent a day using Claude Code with the environment variable `ANTHROPIC_BASE_URL` pointing at a third-party proxy. The proxy answered in the Anthropic API's format while translating another provider's tool calls. The next morning she unsets the variable, so Claude Code connects directly to the Anthropic API, and she resumes yesterday's session.

**What the session file holds.** Because something other than the Anthropic API produced the replies, the saved history includes tool content that the Anthropic API doesn't accept. A translating proxy of this kind is the typical way such content gets into a session file.

**What she sees on v2.1.246 or later.** While loading the session, Claude Code removes the unacceptable content. Previewing a saved session has the same effect. Where the removed content sat between two thinking blocks, this line marks the spot:

```text
[Unsupported tool content removed]
```

Priya has nothing to fix. The session carries on without the removed material.

**What she would see on an older version.** Before v2.1.246, Claude Code sent the tool use and its result back to the API, and each turn of the resumed session failed with a 400 error of this kind:

```text
messages.1.content.0.server_tool_use.name: Input should be 'web_search', 'web_fetch', ...
```

Those versions don't remove the content, so the remedy is to update and then resume the session again:

```bash
claude update
```

**If she had kept the proxy.** The removal happens only on a direct connection to the Anthropic API. A session that runs through a proxy, or on another provider, gets its saved history loaded unchanged.